**Q: I ran `cargo fmt` on my anthropic-sdk-rust branch, so the imports and layout should meet the repo's style now, right?**

A: Not necessarily. The style notes in the anthropic-sdk-rust CLAUDE.md require one `use` statement for each crate, in examples too. `./scripts/format` combines them in code, and a plain `cargo fmt` does not.

The contents of `json!` also need attention by hand, since rustfmt leaves that macro alone. It is laid out like JSON, on one line if it fits and otherwise with one key a line:

```rust
json!({ "a": 1 })
```

File layout has a rule as well: a module with child modules is `foo/mod.rs`, not `foo.rs` beside `foo/`.